**Why every simulator call looks accepted**

Mei administers Claude Code permissions for her company's iOS group. She built a report of blocked simulator calls from Claude Desktop, and it is always empty, even though developers say some calls were turned down.

Her report filters on `sdk_host.decision` in Claude Code's OpenTelemetry event `claude_code.host.mobile_simulator.action` (Claude Code v2.1.213 or later). That attribute can't show a block, because it is the constant `"accept"`. It stays `"accept"` even when the simulator tool itself refuses the call, such as for a device that the user didn't allow.

Calls that Claude Code rejects don't send this event at all. To find calls that Claude Code rejects by permission policy, Mei should query the tool decision events with `decision: "reject"` and rebuild her report on those.